**Task types in `@anthropic-ai/claude-agent-sdk/sdk-tools`**

`@anthropic-ai/claude-agent-sdk/sdk-tools` gained eight exported types in version 0.2.141 of the Claude Agent SDK for TypeScript, one input type and one output type for each Task tool (`TaskCreate`, `TaskGet`, `TaskUpdate`, `TaskList`). The same release included all eight in the `ToolInputSchemas`/`ToolOutputSchemas` unions.

```ts
import type {
  TaskCreateInput, TaskCreateOutput,
  TaskGetInput, TaskGetOutput,
  TaskUpdateInput, TaskUpdateOutput,
  TaskListInput, TaskListOutput,
} from '@anthropic-ai/claude-agent-sdk/sdk-tools';
```